A DevOps engineer at a game studio maintains near-identical token scripts, one for each internal tool, and every fix has to be made twice.

One script can serve several servers in Claude Desktop on 3P. An entry in `managedMcpServers`, the managed list of MCP servers, can point `headersHelper` at an executable that prints HTTP headers as JSON. The app normally runs it with `CLAUDE_CODE_MCP_SERVER_NAME` set to that entry's `name`. The script should put the variable in double quotes, compare it with the names it expects, and not pass it to another command:

```sh
#!/bin/sh
case "$CLAUDE_CODE_MCP_SERVER_NAME" in
  builds) token="$(/opt/studio/get-token builds)" ;;
  assets) token="$(/opt/studio/get-token assets)" ;;
  *) exit 1 ;;
esac
printf '{"Authorization": "Bearer %s"}\n' "$token"
```

Here `get-token` is the studio's own tool. Each branch passes it a fixed word, never the variable, and an unexpected name ends the script.